So that a business owner does not have to correct the same sort every week, a second occurrence of the same override is treated as a change to the lead criteria and written into the stored file. Each override also gets its reason noted. These instructions to Claude appear in `qualification.md`, the reference file holding the owner's criteria for the speed-to-lead skill in Anthropic's Small Business plugin.